Henrik supervises two junior lawyers and will not sign off on an analysis of a new AI rule unless he understands the order in which the work was done and what it was compared against.

In Anthropic's claude-for-legal repository, the reg-gap-analysis skill of the ai-governance-legal plugin sets that order. It tells Claude to begin by reading the team's practice profile:

```
~/.claude/plugins/config/claude-for-legal/ai-governance-legal/CLAUDE.md
```

Claude is to confirm that two parts of it are populated: the regulatory footprint, which records what already applies, and the use case registry, which records what AI the company runs. Next comes scoping, or whether the regulation applies at all. If it does, Claude extracts the requirements, diffs them against the current state in that same file, and prioritizes the gaps. The profile is read first because it is the baseline for the whole comparison.